Step 5 of the `dsar-response` skill, in the privacy-legal plugin of Anthropic's claude-for-legal repository, produces two letters for a Data Subject Access Request (DSAR): an acknowledgment (Step 5a) and a substantive response (Step 5b). The skill's reason is that most regimes expect or require a prompt acknowledgment separate from the substantive response. It says to produce both and not to collapse them into a single letter that waits until the 45-day deadline to go out.